Containers for the Claude API's code execution tool, the sandboxed environments in which Claude runs code on Anthropic's infrastructure, persist for 30 days. A container is not limited to the request that first used it and can be reused across requests. To reuse one, extract `container.id` from a response and pass it as `container` on subsequent requests, which maintains state such as files.